The `ant` CLI, the command-line tool for the Claude API, accepts credentials from several sources: interactive sign-in, API keys, named profiles and Workload Identity Federation. Interactive sign-in is the one-command option:

```bash
ant auth login
```

It is intended for local development and for scripting on your own machine. Workloads that run non-interactively, such as CI, servers and containers, should authenticate with Workload Identity Federation and not with that command.